To look up the API surface index of the Zoom Video SDK for Android, the address is https://marketplacefront.zoom.us/sdk/custom/android/index.html, while material on getting started and integration is at https://developers.zoom.us/docs/video-sdk/android/. These two URLs are the documentation anchors listed by the Android reference map, a file in the video-sdk skill of the Zoom plugin for Claude. That plugin is partner-built and is published in the GitHub repository `anthropics/knowledge-work-plugins`.